A division president at a logistics firm keeps meeting the same rival in bids and asks what the market would look like if her company bought it. S&P Global's tear-sheet skill handles this question in the Competitive Displacement bucket of its Corporate Development (Corp Dev) tear sheet, which is part of Strategic Fit Analysis. The bucket asks whether the target is a competitor, or whether acquiring it removes a competitor from the market. It then requires two things: naming the target's key competitors and explaining how the competitive landscape would change after the acquisition. Names alone do not satisfy the format, since each bucket must be 2-3 sentences of analytical reasoning about what the finding means for the deal.